**`speed`, `query_source` and `effort` on `claude_code.api_request`**

`speed`, `query_source` and `effort` describe how a request was made on Claude Code's OpenTelemetry event `claude_code.api_request`. `speed` is `"fast"` or `"normal"`, showing whether fast mode was active. `query_source` names the subsystem that issued the request, such as `"repl_main_thread"`, `"compact"`, or `"agent:custom"` for a user-defined subagent. `effort` is the effort level applied: `"low"`, `"medium"`, `"high"`, `"xhigh"` or `"max"`. It is absent when Claude Code sends no effort level, for example on a model that doesn't support effort.